During a busy product webinar, an events coordinator named Luis watches his live analysis tool stop producing results. The logs show the number 429 again and again. The tool sends transcript text to a free model many times a minute.

The Zoom plugin's guide to AI integration with RTMS, the Zoom feed that delivers audio and transcript data from meetings, webinars and Video SDK sessions, covers this case. According to that guide in the anthropics/knowledge-work-plugins repository, free models via OpenRouter (Gemma, Qwen and DeepSeek) are subject to rate limiting, and callers may get 429 errors.

The guide suggests two measures: implement retry with backoff, and stagger requests. Retrying with backoff means waiting before sending a rejected request again. Staggering means spreading requests out over time so that they do not arrive together. Luis asks his developer to add both before the next webinar.